An open-source maintainer clones contributors' forks and runs Claude Code over them with the `-p` flag to summarize changes. She has never marked those folders as trusted and assumes that nothing shipped inside a fork can launch a command on her machine.

That assumption doesn't hold for project skills. A skill in the project can define hooks, commands that execute automatically at lifecycle events, in its YAML frontmatter. Those hooks follow the same workspace trust rule as hooks in settings files, which means they can run under `-p` in a folder she hasn't trusted. They don't run before the skill is invoked, but Claude can invoke a skill as well as she can.

Before a `-p` run on an unfamiliar fork, she should read the `hooks:` frontmatter of its skills along with the hooks in its settings files.